An event-ticketing company uses Amazon Bedrock and plans a long-running agent that reconciles venue seating charts. The developer hopes history will be trimmed with no configuration, as Managed Agents does, and wants to know where that is offered.

Compaction replaces older context with a summary. The always-on version in Managed Agents is in beta and listed on three platforms: the Claude API, Claude Platform on AWS, and Claude Models on Google Cloud (Anthropic managed). Amazon Bedrock and Amazon Bedrock (bedrock-runtime) list threshold compaction for the Messages API only.

That leaves two routes. Staying on either Bedrock option means calling the Messages API with a listed model such as Claude Sonnet 5.5, sending the `compact-2026-01-12` beta header, and adding a `compact_20260112` edit to `context_management.edits`. Using Managed Agents compaction means running on one of the three platforms above.